"Update the prices in `catalog.json` for the spring sale" is the task a furniture retailer's developer gives her agent. She then downloads nothing new, since she expected the file she supplied to change.

In Claude Managed Agents (beta), a mounted input is a read-only copy, so editing it in place is impossible. The fix is to have the agent save its revision in `/mnt/session/outputs/`. Files written there become available through the Files API, scoped to that session. Her task now reads: take `/mnt/session/uploads/catalog.json` and write the repriced version to `/mnt/session/outputs/catalog_spring.json`. She finds the result in Python:

```python
files = client.beta.files.list(
    scope_id=session.id,
    betas=["managed-agents-2026-04-01"],
)
for file in files:
    print(file.id, file.filename)
```

The `scope_id` filter requires that beta header. The new file can take a few seconds to appear after the session goes idle; if it is absent, she lists again after a short delay.